**Custom VCS setup and teardown for isolated agents in Claude Code**

A project may need its own version control (VCS) steps at the moments when Claude Code's agent worktree isolation makes a worktree or takes one away. Claude Code 2.1.50, released February 20, 2026, supplied two hook events for that setup and teardown work. They are named after the two moments: `WorktreeCreate` and `WorktreeRemove`.